Getting Claude's spreadsheet sample running on a desktop with Bun takes the commands below, plus an Anthropic API key configured before launch through `ANTHROPIC_API_KEY` or entered when the app asks on its first run.

```bash
git clone https://github.com/anthropics/sdk-demos.git
cd sdk-demos/excel-demo
bun install
bun start
```

With npm, the last two lines become `npm install` and `npm start`. The final command launches the Electron application known as the Excel Demo, a Claude Agent SDK sample that is for local development and should not go to production or be used at scale.